**Q: I've been through the anthropics/commerce-agents packages and want my own backend exceptions to reach the model as something meaningful. Which ones are handled already, and where do mine plug in?**

A: Each role's executor comes with a mapping. `ShoppingToolExecutor` maps `NotOffered`, defined in `shopping_agent/backend.py`, which covers one item or seller the store does not serve while the system itself is on. `MerchantToolExecutor` maps `ChangeNotApplicable`, from `merchant_agent/changes.py`.

For your own exceptions, an executor subclass (or a port to another language) maps them in `domain_error`, the hook on `BaseToolExecutor`. You then pass that class as `executor_class=` to the agent, the SDK toolset, or `build_server`. An exception that `domain_error` does not map reaches the model as the executor's `unavailable_text`.